**Q: I've built a few agent stacks myself. In Cresta Conductor, where is the line between what the Claude Agent SDK handles and what Cresta wrote?**

A: The Claude Agent SDK sits beneath Conductor as a general-purpose execution harness. It gathers context, calls tools, writes and runs code, and adapts based on the results. Conductor is the layer above. Cresta designed it as the control plane for agent development that is specific to customer experience (CX). It adds Cresta's CX workflows, tools, and domain context on top of the SDK. Conductor also governs each agent run through four mechanisms: policy, observability, verification, and feedback-driven improvement.